Moving a Claude Managed Agents workload to a `self_hosted` environment shifts the file and bash tools onto the developer's own worker, but it does not shift every prebuilt tool. Searching the web and fetching a URL still happen on Anthropic's servers, exactly as in a `cloud` environment. The tools that keep this fixed location are `web_search` and `web_fetch`.